Before lunch, Mei moved a Claude Code conversation about upgrading her site's dependencies to the background and closed her terminal. Back at her desk she types `claude --continue`, and the program exits instead of opening the conversation.

The message is `Your most recent conversation is running in the background`, followed by that session's ID. `claude --continue` reopens the most recent session in the current directory. It can open a background session that has finished, which requires Claude Code v2.1.257 or later, but not one that is still running. Mei's upgrade is still in progress, so she has two choices. She can attach to the running session from `claude agents`, or she can run `claude --resume` to open the session picker and choose another conversation.